The developer-education lead at an insurance software company wants to turn colleagues' best coding sessions into onboarding lessons. Today she asks engineers to paste terminal output into a shared document, and half the conversation goes missing.

The Compliance API can return these transcripts. On August 11, 2026, it began serving Cowork and Claude Code sessions that run on users' machines, in beta for Claude Enterprise organizations. Calls use the existing Compliance Access Key with the `read:compliance_user_data` scope.

```
GET /v1/compliance/apps/sessions/local
GET /v1/compliance/apps/sessions/local/{session_id}
GET /v1/compliance/apps/sessions/local/{session_id}/messages
```

The first endpoint lists sessions across the organization, the second retrieves one session's metadata, and the third returns its transcript. On August 26, 2026, the session endpoints left beta for Cowork and Claude Code sessions.